# Troubleshooting Claude Tag Connectors

In Claude Tag, a connector is a credential that lets Claude act in an outside tool from Slack. These entries cover common points of confusion.

**"Claude's access" is missing from the settings page.**
Open **Organization settings > Claude Tag** at https://claude.ai/admin-settings/claude-tag and check the **Enable Claude Tag in Slack** switch. **Claude's access**, where connectors and bundles are managed, appears once that switch is on.

**A teammate cannot add a connector or bundle.**
Check their standing in the Claude organization. Adding either one requires the **Owner** role or the **Claude Tag Admin** permission.

**A member's personal connector works in a DM but not in a channel.**
Personal claude.ai connectors apply in one-to-one DMs. In a channel, Claude can use a member's own connectors for that member's own tasks, but the member has to allow it first. Connectors added by an admin are different: they belong to the agent identity rather than to a person.

**An answer covers only part of a cross-system question.**
Check whether every relevant system is connected. Relating a ticket to a deploy and an error rate needs all three systems, which is why read-only connectors are most useful in combination.

**Claude reads from a tool but cannot write to it.**
Claude can never exceed what the key allows, so check the permissions of the connected account. For code and issue tracking tools, read and write is the recommended access. For knowledge and docs, warehouse, monitoring, and go-to-market tools, read-only is the intended setting.